**Linking a conversation reset to its `/clear` message in the TypeScript Agent SDK**

A Claude Agent SDK app may need to know which user message caused a conversation reset and what time to show for it. With Claude Code v2.1.281 or newer, `SDKConversationResetMessage` can answer both. The `uuid` of the message that held the `/clear` comes back as `user_message_uuid`. The moment of the reset, an ISO 8601 UTC string suited to display but not to sorting messages, comes back as `timestamp`. Either one may be absent.

```typescript
if (message.type === "conversation_reset") {
  console.log(message.user_message_uuid, message.timestamp);
}
```